**Troubleshooting: Zeros and Errors That Content Changes Never Fix**

*Context:* a Claude-powered app is being improved round by round against a fixed eval, and the harness is the code that runs each case and collects its output for grading.

**Symptom.** Certain cases fail in every round, whatever content is added to the artifact under tuning.

**Background.** The analyze, apply, run cycle treats each failure as something the artifact caused. With the easy gaps filled, that premise weakens, and more of what remains comes from the harness, the grader, the artifact's structure, or variance. A content edit cannot reach those causes.

**Check 1: did the case error out?** An auth failure, a timeout, a rate limit, or a broken environment setup can end a case before the model has produced anything scorable. Such cases belong to the harness/infra bucket. Repair the harness, and drop the errored cases from the denominator until the repair lands.

**Check 2: is the zero really a grade?** Some harnesses assign a score of zero to an infrastructure failure and raise no error. Open the transcripts of zero-scored cases and look for infra markers: exhausted retries, stall ceilings, empty outputs. Cases with those markers are harness/infra failures too. Settle on a rule for handling these scored-in zeros first, and compare scores across variants only afterward.

**Check 3: is the answer actually right?** If the run completed and the output looks correct to you while the grader marks it wrong, the bucket is grader disagreement. The same holds when the prompt asks for one thing and the rubric for another. Correct the grader, then re-grade every variant in place using the stored outputs.